A drone-survey company rents bare servers, runs its own Kubernetes distribution on them, and wants agents to process flight logs there. Every install example that the developer has seen assumes Google Kubernetes Engine (GKE).

Self-hosted Claude Managed Agents installs on other clusters with the same steps, though the prerequisites and a few chart values differ. The `platform` value in `cma-values.yaml` names the kind of cluster: `eks` for Amazon EKS, `aks` for Azure Kubernetes Service, and `generic` for anything else. The drone company picks `generic`, which also requires a RuntimeClass for gVisor or another sandboxed runtime. Its name goes in `runtimeClass.name`:

```yaml
platform: generic
runtimeClass:
  name: my-sandboxed-runtime   # your RuntimeClass
```

Whichever of the three values applies, the cluster needs the upstream Agent Sandbox controller with its extensions, plus a network plugin that enforces NetworkPolicy.